**Is something broken if there's no wrap-up after tool use?**

*My file-cleanup agent used to explain its results. On a newer Claude model it runs tools and moves on with barely a word. Did I misconfigure the API call?*

Probably not. Claude's latest models are less verbose than earlier ones and might leave out detailed summaries for efficiency unless prompted otherwise. In an agent, that can mean going directly from a tool call to the next action with no verbal recap. For more visibility into the work, add this line to your prompt:

```text
After completing a task that involves tool use, provide a quick summary of the work you've done.
```

Some models depart from these communication defaults, so also check the prompting guide for the specific model you run.